**Reading schema-shaped data from a Claude response in Ruby**

To use the fields that Claude extracted under a raw JSON schema (a structured outputs request), Ruby code first needs the JSON string and then a hash. The string lives in the response's text block, found by comparing each content block's type with a symbol, `:text`. Parsing produces string keys, so a value is looked up as `contact["name"]` or `contact["demo_requested"]`. In the Claude Ruby SDK, the search is `response.content.find` and the parsing is `JSON.parse`.

```ruby
# response is the value returned by client.messages.create
text = response.content.find { it.type == :text }.text
contact = JSON.parse(text)
puts contact["name"]
puts contact["demo_requested"]
```